The CloudFormation stack of an Enterprise Frontier Safeguards (EFS) customer-held Amazon S3 bucket is the thing its owner deletes to end Anthropic's access. There is a required order: read "Stop using your bucket" in Anthropic's documentation first, and delete the stack second. The deletion is not an erase operation. The bucket, the bucket policy, the lifecycle rules and the KMS key all stay in the AWS account, and the retained data stays in the bucket until the owner deletes it.